A line like the following can appear above the Claude Code prompt once a turn finishes:

```text
 ☂  Showers  67% of context  134.4k / 200k   last turns ▁▂█  ▲ +98.3k last turn
```

Read from left to right, it gives an icon and word describing how full the context window is, then the percentage in use, then the tokens used against the window's size (134.4k of 200k). Next comes a block-character chart that covers the last 12 turns, and finally the growth from the most recent turn, 98.3k here. The mod that draws this band is Token Weather, published in anthropics/claude-code-playground.